**Q: I assumed the Research Desk analyst just needs to summarize the risks listed in this year's filing. Is that all the grading looks for?**

No, the grading also asks for a comparison with the year before. The Research Desk, workshop sample code in anthropics/cwc-workshops, grades each filing analyst agent with a rubric criterion named "Risk work is comparative", which checks two fields of the analyst's JSON scorecard. The `top_risks` field must reflect the filing's Item 1A. The `risk_factor_changes` field must describe genuine differences versus the prior year's filing, not generic boilerplate. When the risk factors have not shifted, the analyst satisfies the criterion by stating that nothing material changed. A summary of the current filing alone would cover only the `top_risks` half.